To plan a LinkedIn PDF carousel or document post around a single useful professional concept, with accessible text and supporting evidence, a writer needs a slide-by-slide outline. In the Claude marketplace plugin LinkedIn Posts Skills - Automations.app, the skill that prepares such an outline is `linkedin-document-carousel-outline`.